**Which of Anthropic's named tools work with Claude on Google Cloud (the Google managed version)? Mostly curious about memory and browser use.**

Both of those work. Tool use is a supported feature of Claude Models on Google Cloud (Google managed), and it includes six named tools: the Bash tool, the browser use tool, the computer use tool, the memory tool, the text editor tool and the web search tool.

Some similar-sounding tools are absent. Three server-side tools aren't supported on this offering: code execution, web fetch and advisor. So web search is available while web fetch is not, and the Bash tool is available while code execution is not. Programmatic tool calling, Agent Skills and the MCP connector are unsupported there too.